**Q: Body field, header, error message: which one do I trust when Claude says a replayed thinking block no longer matches?**

On models with preserved thinking, such as Claude Fable 5.2 or Claude Haiku 5.5, a prefix break happens when the history before a `thinking` block changes between requests. The Claude API reports it in three places, ranked by reliability:

1. `input_transformations` in the response body. This is the contract, and it requires the `thinking-binding-controls-2026-08-01` beta header.
2. The `anthropic-thinking-prefix-mismatch` response header, when present. It is unpublished and may change or stop without notice.
3. The 400 error text, returned when `thinking.block_binding.prefix_mismatch_behavior` is `"error"`.

Treat all three as confirmation of what a diff of your consecutive requests already detected.